**`Grep` and `Glob` in Code Mode**

`Grep` and `Glob` let code search files without running a `Bash` command, by default, in Claude Code's experimental Code Mode, where Claude writes JavaScript that makes tool calls. If your `Bash` rules or hooks check file searches, cover these two tools with the same kind of check. For a hook, use the matcher `Grep|Glob` and read input such as `pattern` and the optional `path`. For rules, `deny` entries remove both tools, and `ask` entries require approval:

```json
{
  "permissions": {
    "ask": ["Grep", "Glob"]
  }
}
```